**Questions and answers on the Zoom plugin's Android Meeting SDK configuration**

*Where is the list of variables, and what is on it?*
It sits in the Zoom plugin, under `partner-built/zoom-plugin` in Anthropic's knowledge-work-plugins GitHub repository, as a reference file for the Android Meeting SDK. The list has six entries:

```
ZOOM_SDK_KEY
ZOOM_SDK_SECRET
ZOOM_MEETING_NUMBER
ZOOM_MEETING_PASSWORD
ZOOM_ROLE
ZOOM_ZAK
```

*Is the meeting passcode always needed?*
No. The reference gives `ZOOM_MEETING_PASSWORD`, the meeting passcode, the requirement level "Conditional", unlike the plain "Yes" given to the key, the secret and the role. When an app needs the passcode, the Zoom invite details and the Meetings API are the places to find it.

*Which value is decided by the app instead of being copied from Zoom?*
That value is `ZOOM_ROLE`, the signature role. Its origin is listed as the app's business logic, so the app determines whether a participant is an attendee (`0`) or a host (`1`). The variable is required in either case.

*Can the Android app generate its own signature?*
The reference says it should not. Its notes restrict Meeting SDK signature generation to the server side only.

*What is the mobile client's part, then?*
According to the same notes, the mobile client is a consumer of short-lived tokens. It is not meant to be the holder of secrets, which keeps the signing secret `ZOOM_SDK_SECRET` on the server.